Ten minutes before a renewal meeting, an account manager can't remember what the customer said on their last call or where the deal stands. He wants to ask in plain words and get an answer based on what actually happened. His company records this work in Salesloft, and the Salesloft listing on the Claude marketplace covers this kind of question.

Once it is added, he can ask Claude about five subjects: deals, accounts, contacts, conversations and pipeline status. According to the listing, answers are grounded in real engagement data, call transcripts and deal activity. His question about the last call is a question about a conversation, and call transcripts are one of the named sources. His question about the renewal concerns a deal, and deal activity is another. He adds it with the "Add to Claude" button at claude.com/marketplace/plugins/salesloft.